# Troubleshooting: unexpected values in `chat_cowork_unified_metrics`

These entries apply to the Claude API's List User Activity endpoint (`GET /v1/organizations/analytics/users`), which serves Claude Enterprise organizations and requires a key with the `read:analytics` scope. `chat_cowork_unified_metrics` covers activity recorded while a member had Chat and Cowork unified (Cowork's features inside claude.ai chat) turned on, and it is left out of the response where that mode is not available.

**Chat messages look low next to `chat_metrics.message_count`.** The two numbers are not directly comparable. Once Claude runs code or edits a file in a chat, to take two examples, that chat can begin counting as a Cowork session. Messages sent afterward can then be counted in `sessions.message_count` and not in `chat.message_count`.

**The file count is higher than what the member uploaded.** `chat.distinct_files_uploaded_count` counts distinct files linked to the user, which covers their uploads and also images that Claude's tools return while it works. It often includes files Claude delivers to the user in Chat, which sets it apart from `chat_metrics.distinct_files_uploaded_count`. A long text pasted into Chat usually adds one file.

**Shared-artifact views never show a number.** `chat.distinct_shared_artifacts_viewed_count` is always null, since views of shared artifacts are not currently measured.

**Multi-edit calls are 0 for a member who edits many files.** Expect `sessions.multi_edit_tool_count` to be 0 whenever it is not null. Claude no longer has a multi-edit tool, and each edit is now its own Edit tool call. Read `sessions.edit_tool_count` and `sessions.file_edit_count` to see that work.